A chained Bash call in Claude Code can remain in the sandbox although one of its commands is excluded. `npm ci && docker build .` shows this: with `docker *` as the only exclusion, the `npm ci` part has no matching entry, so the call isn't released. A call leaves the sandbox only if each command in it is covered, and certain shapes of call are kept inside regardless. This is how Claude Code applies the patterns in `sandbox.excludedCommands`.